`access_token` and `expires_in` are returned by a successful Workload Identity Federation (WIF) token exchange, in which a workload such as a GitHub Actions job trades its identity token for short-lived Claude API access. The `access_token` value starts with `sk-ant-oat01-`. The `expires_in` value is expressed in seconds.